**sec-default during a plugin load**

The `sec-default` mod's pinned variables, the environment variables a person's plugin may not set or unset, stay pinned while Claude Code loads plugins. From the first admission until the set of plugins serves, any operation a plugin makes, including one it left running between the load's steps, is raised through the plugins admitted so far, with `sec-default` first. A person's `plugin.register` hook that touches a pinned variable is therefore refused then, the same as at any later time.